**Q: To keep payloads small, I only put the tabs that changed into `tabs` on my `browser_state` blocks. Is that how the Claude API expects it?**

It isn't. On the beta Messages endpoint, `browser_state` is the block in a `tool_result` that reports your browser after a browser toolset member call, and its `tabs` array is a full inventory rather than a delta. List every tab that is open once the call has finished, including the ones the call never touched.

The array holds at most 100 entries. It may be empty. As soon as it contains anything, exactly one entry has to carry `active: true`, so a non-empty list with no active tab, or with two, breaks the rule. Tabs that the call newly opened are reported separately in the optional `state_changes` array.